Local Falcon, a plugin in the Claude marketplace for tracking how businesses appear in search, supports seven platforms. Two are local search platforms: Google Maps and Apple Maps. The remaining five are AI search platforms: Google AI Overviews, Google AI Mode, ChatGPT, Gemini, and Grok. The plugin is an MCP server that connects Claude to a Local Falcon account.